Unattended applies of Claude API resource files need two things on the command line: approval given in advance and the project directory. Lacking approval and a terminal, the `ant` CLI's `ant apply` shows its plan and halts with `cannot ask for confirmation without a terminal; re-run with --yes to apply, or --dry-run to see the plan only`. Lacking the directory, it reconciles just the files recorded in `claude-lock.json`, so a newly added `vaults/` or `environments/` file is passed over. The command that supplies both is `ant apply --yes .`.